A developer maintains a small invoicing app that drafts payment reminders with Claude. To log the request ID of each call, she uses `.with_raw_response`, the accessor in the `anthropic` Python SDK that returns the HTTP response object instead of only the parsed message. After upgrading from 0.x to 1.x, a debug line prints a class name she does not recognize.

The return type changed between major versions. In 0.x, `.with_raw_response` produced a `LegacyAPIResponse` whether the client was sync or async. In 1.x, a sync client hands back an `APIResponse` and an async client hands back an `AsyncAPIResponse`. Neither class is new to the SDK: `.with_streaming_response` already returned them in 0.x, so both accessors now share the same pair. Her reminder job runs on a sync client, which means the object she sees is an `APIResponse`.